Reading succeeds while editing and removal fail for one group of Claude Tag Bundle credentials. People manage these in claude.ai, and the Claude Tag API (beta, for Claude Enterprise organizations only) is limited to returning them. Both `POST /credentials/{credential_id}` and `DELETE /credentials/{credential_id}` answer with `400` and `credential_read_only`. To recognize one before sending either request, look at the field that marks the group: `read_only`, spelled `readOnly` in Java and PHP and `ReadOnly` in C# and Go, which is `true` for them.